A solo developer has coding work and client projects running in different Claude products, and switching among them to relay instructions eats into his day. Claude Duet, Anthropic's proactive agent for work, has a separate app built for coordinating work across Claude. As of the December 10, 2026 release, he can start a project or a Claude Code session from the Claude Duet app and choose what it can read and act on. Claude Duet can message his Claude Code sessions and projects without showing a permission card each time, so he doesn't have to approve every message. Those messages are still reviewed, because Auto mode checks each one. For significant requests, Claude is designed to still ask him.